**Keeping a rollback option when upgrading to Managed Agents 0.20.0**

A single dynamic workflow run narrows your rollback options on self-hosted Claude Managed Agents 0.20.0. Once one has happened, rolling back means restoring a backup and giving up everything written since. Because 0.20.0 enables dynamic workflows by default, you need to switch them off yourself while you evaluate the release. The switch is the server setting `workflows.enabled`, which should stay `false` until you have decided to remain on 0.20.0. Make the edit only in the new release's files. On Docker Compose, add this to `compose.config.yaml`:

```yaml
workflows:
  enabled: false
```

Kubernetes deployments put it under `server.config`.